**Q: I've executed all the tools Claude requested in one turn. What's the manual Python code to get its final answer?**

Build one `tool_result` per call, append Claude's assistant turn and a single user message holding the results, then call the Claude API again with the same `tools`. In this Python SDK example for `claude-opus-5-6`, `response` is the reply that contained the calls and `outputs` is your own dictionary of results keyed by call ID:

```python
tool_uses = [block for block in response.content if block.type == "tool_use"]
tool_results = []
for tool_use in tool_uses:
    result = outputs[tool_use.id]
    tool_results.append(
        {"type": "tool_result", "tool_use_id": tool_use.id, "content": result}
    )

messages.extend(
    [
        {"role": "assistant", "content": response.content},
        {"role": "user", "content": tool_results},
    ]
)

final_response = client.messages.create(
    model="claude-opus-5-6", max_tokens=1024, messages=messages, tools=tools
)
```

Read the answer from the block in `final_response.content` whose `type` is `text`.